**One of our MCP tools sometimes never answers. Where does the deadline go: the agent, the worker or the MCP client?**

Set it on the MCP client. When a self-hosted Claude Managed Agents (beta) worker serves an MCP server's tools as custom tools, the Python `ClientSession` accepts `read_timeout_seconds`, given here as a `timedelta`:

```python
from datetime import timedelta

async with (
    streamable_http_client(MCP_SERVER_URL) as (read, write, _),
    ClientSession(
        read, write, read_timeout_seconds=timedelta(seconds=60)
    ) as mcp_session,
):
    await mcp_session.initialize()
```

With the timeout in place, a hung tool call ends as an error result rather than a stalled call. Apply it to the session the worker opens at startup, since that one session carries every forwarded call.